**How do I keep "listed agents only" behavior on `multiagent_20261001`, with workflows turned on?**

Lock it in two places. In Claude Managed Agents (beta), the older `coordinator` type delegated only to the agents it listed. The newer type allows inline agents, which the agent defines itself, by default for both direct delegation and workflow runs. Disable them under `subagents` and under `workflows`, and repeat your agents in `workflows.predefined_agents`, because a run doesn't use the roster. In Python:

```python
team = [reviewer.id, test_writer.id]
multiagent = {
    "type": "multiagent_20261001",
    "subagents": {"type": "enabled", "predefined_agents": team,
                  "inline_agents": {"type": "disabled"}},
    "workflows": {"type": "enabled", "predefined_agents": team,
                  "inline_agents": {"type": "disabled"}},
}
```

Send the whole block in one `agents.update()`. This type isn't accepted on Amazon Bedrock.